**Q: If I set `max_items = 0` on `anthropic_skills`, I get an empty list back, right?**

No, zero has the opposite effect. In the `anthropic_skills` data source of the Anthropic Terraform provider (`anthropics/anthropic`, in public beta), `max_items` is an optional Number that sets the maximum number of items to fetch. When it is 0, or when it is left unset, all items are fetched. To cap the number of skills that come back in the read-only `items` list, give the argument the limit you want. This block fetches at most 10 skills:

```hcl
data "anthropic_skills" "limited" {
  max_items = 10
}
```

Removing the `max_items` line, or changing 10 to 0, fetches every item.